Composite mode and Components mode are the two ways of using the Zoom Video SDK UI Toolkit, a prebuilt video UI library for the web, as described by the ui-toolkit skill of the partner-built Zoom plugin in Anthropic's knowledge-work-plugins repository. Composite mode renders the full UI in one container. Components mode works with individual UI pieces instead. The skill gives each mode its own quick start and lists choosing between them as a step in its learning path for newcomers.